A student intern has been asked to add an automated identity for a build job to her team's Anthropic setup, and she wants the smallest configuration that will work before she reads about the options.

With the Anthropic Terraform provider (`anthropics/anthropic`, in public beta), the resource is `anthropic_service_account`, which manages a named non-human identity in the organization. A name is all it needs. The example in the provider's documentation is three lines long:

```terraform
resource "anthropic_service_account" "example_service_account" {
  name = "ci-deploy-bot"
}
```

Here `ci-deploy-bot` is only a sample name, so she substitutes one that suits her build job, using lowercase letters, digits and hyphens. The block is complete because `name` is the sole required argument. The other arguments are optional: `deletion_protection` defaults to `true`, `organization_role` defaults to `developer`, and `description` can be left out.